Error interception and result modification are both covered by the SDK tool runner (beta) for the Claude API. Error interception means inspecting a tool result before it returns to Claude, through `generate_tool_call_response()` or `generateToolResponse()`, so that you can stop early or handle the error yourself. Result modification means changing the result before it goes back, for example adding `cache_control` for prompt caching. Neither one is a reason to write a manual agentic loop.